A birdwatching society's volunteer runs one small Python program that has Claude tidy the weekend's sighting lists. He wants the first launch to set the assistant up and all later launches to skip that step.

The guarded setup pattern of Managed Agents (beta, Claude Platform) does this. `agents.create()`, which saves the agent's configuration, appears only in a setup script or behind a check for a missing ID. The returned ID is persisted in a config file, an environment variable or a secrets manager. Each run loads it and calls `sessions.create()` to start a session.

```python
agent_id = load_id()  # his own helper
if agent_id is None:
    agent = client.beta.agents.create(...)
    agent_id = agent.id
    save_id(agent_id)  # his own helper; also store agent.version

session = client.beta.sessions.create(agent=agent_id)  # only the agent field shown
```

Without the guard, every launch would leave an orphaned agent behind and wait on a needless create call.